**Coding agents and prompt cache reads in production**

Coding agent loops on the Claude API that use prompt caching draw most of their input from the cache. In first-party usage for the 14 days ending August 23, 2026, about 72% of coding organization-days (one organization's usage on one day) read 80% or more of their input tokens from it. A six-hour sample of coding requests with 25 or more prior tool calls split 92% cache read, 7% cache write and under 1% uncached.